**Q: Why would a company put off a database migration for years? It doesn't sound that expensive to me.**

The labor cost is what stops them. Anthropic's case study on Caylent, an AWS cloud consultancy, says one database migration can cost more than 10,000 hours of engineering work before a single workload is validated.

When a customer moves from a legacy commercial database to a modern open-source one on AWS, thousands of stored procedures have to be translated one by one. Each takes roughly four hours, and the engineer doing it must be fluent in both platforms, which is rare expertise. Faced with that bill, many of Caylent's customers deferred migration entirely and let technical debt compound.